Anneke's company routes Claude Code through an LLM gateway, a service that sits between Claude Code and the model provider. The provider behind it rejects requests carrying `output_config.format`. Her stopgap was `CLAUDE_CODE_DISABLE_EXPERIMENTAL_BETAS`, but that also turned off other pre-release capabilities her team wanted.

A narrower switch fits better. With `CLAUDE_CODE_DISABLE_STRUCTURED_OUTPUTS` set to `1`, Claude Code stops sending the structured-output `output_config.format` field along with the `anthropic-beta` value that pairs with it. The other pre-release capabilities that `CLAUDE_CODE_DISABLE_EXPERIMENTAL_BETAS` would turn off stay on.

She removes the broad variable and adds the narrow one to `~/.claude/settings.json`:

```json
{
  "env": {
    "CLAUDE_CODE_DISABLE_STRUCTURED_OUTPUTS": "1"
  }
}
```

Removing a variable from the file takes effect on the next launch, so she restarts `claude`. The new variable requires Claude Code v2.1.288 or later.